Interrupting and deleting are distinct actions on a Claude Managed Agents session, and they use different requests. Deletion targets the session's own URL with `DELETE /v1/sessions/$SESSION_ID`. An interrupt is a `POST` to the `/events` path beneath it, the same path that receives user messages, sent with the common Managed Agents headers, including the beta header `anthropic-beta: managed-agents-2026-04-01`. The body for `https://api.anthropic.com/v1/sessions/$SESSION_ID/events` holds a single event whose type is `user.interrupt`:

```json
{"events": [{"type": "user.interrupt"}]}
```